# Prompt Review: A Debugging Request for Claude

**Submitted prompt**

```
Debug my code using the documentation.

from datavortex import Pipeline, DataSource

def process_data(input_file, output_file):
    pipeline = Pipeline()
    source = DataSource.from_csv(input_file)

# Creating a data source from data vortex
csv_source = DataSource.from_csv("data.csv")
```

**Reviewer's comments**

Two different kinds of material run together here. The function at the top is the code to be fixed, and the last two lines are documentation. Both are Python, and both call `DataSource.from_csv`, so nothing in the text shows where one stops and the other starts. Claude has to guess which part is the buggy code and which part is the reference.

Please wrap each part in XML tags, which are paired markers such as `<docs>` and `</docs>`. Each pair acts as a container for one portion of the prompt and gives Claude a clear delimiter to work from.

**Suggested revision**

```
Debug my code using the documentation.

<my_code>
from datavortex import Pipeline, DataSource

def process_data(input_file, output_file):
    pipeline = Pipeline()
    source = DataSource.from_csv(input_file)
</my_code>

<docs>
# Creating a data source from data vortex
csv_source = DataSource.from_csv("data.csv")
</docs>
```

**What the change accomplishes**

With `<my_code>` around the function and `<docs>` around the reference lines, Claude can easily identify what needs debugging and what is there to be consulted. The tags help it parse the two content types, and they improve its ability to understand how the parts relate: one block is the subject of the request, and the other supports the work on it.

Our team benefits as well. Prompts structured with XML tags are more maintainable and easier to debug, because each piece of content has a labeled place that a reader can find.